**`bash_code_execution` event order in a stream**

`bash_code_execution` is the name on the `server_tool_use` block when Claude's code execution tool runs a Bash command. In a streamed Claude API response, the block opens with `content_block_start`, its input follows in `content_block_delta` events, and the stream pauses during the run. The result then opens at the next index with `stdout`, `stderr`, `return_code` and `content`.

```sse
event: content_block_start
data: {"type": "content_block_start", "index": 1, "content_block": {"type": "server_tool_use", "id": "srvtoolu_xyz789", "name": "bash_code_execution"}}

event: content_block_delta
data: {"type": "content_block_delta", "index": 1, "delta": {"type": "input_json_delta", "partial_json": "{\"command\": \"python analyze.py\"}"}}

event: content_block_start
data: {"type": "content_block_start", "index": 2, "content_block": {"type": "bash_code_execution_tool_result", "tool_use_id": "srvtoolu_xyz789", "content": {"type": "bash_code_execution_result", "stdout": "   A  B  C\n0  1  2  3\n1  4  5  6", "stderr": "", "return_code": 0, "content": []}}}
```